"Make a deck about our hiring plan," a startup founder typed, and the slides that came back could have described any company. None of the arguments she had in mind appeared.

With Claude Slides, which builds a deck in a conversation with Claude, a generic result that misses your points means Claude had little to work from. The fix is to supply the material and ask again. She can give Claude her notes, the source file, or the earlier conversation in which she worked the plan out. The founder attaches her headcount spreadsheet, pastes the notes from her planning meeting, and repeats the request, this time with the actual roles and reasons in front of Claude.